`POST /v1/messages/count_tokens` is the Claude API's token counting route, usually called the `count_tokens` endpoint. A request names a Claude model and supplies messages, and the response reports an accurate count of the tokens in that input for that model. The Anthropic Python SDK exposes the endpoint as `client.messages.count_tokens`, the TypeScript SDK as `client.messages.countTokens`, and the `ant` CLI as `ant messages count-tokens`. Because each count applies to a single model, the request should carry the model ID planned for inference.